Renata manages the product roadmap for an online language school. Teachers have asked for in-class text messages, saved lessons and live written transcripts, and she wants to know whether the mobile video library her engineers chose has building blocks for these before she schedules the work.

According to the React Native module map in the partner-built Zoom plugin (video-sdk skill, in Anthropic's knowledge-work-plugins GitHub repository), the Zoom Video SDK for React Native has an area called helpers, listed in five groups:

- session/user helpers
- audio/video/share helpers
- chat and the command channel
- recording, live stream and live transcription
- phone/CRC/annotation/subsession helpers

Her three requests match entries in that list. Text messages fall under chat, while saved lessons and transcripts fall under recording and live transcription, which share one group with live stream.